Suppose a team changes a prompt or adjusts prompt caching in its Claude application and wants to know whether the change helped. The team might also want alerts, ongoing monitoring of product performance, more efficient use of its allocated rate limit capacity, or analysis beyond what the Claude Console offers. For a Claude Console organization, the legacy Usage and Cost API supports all of these tasks through `/v1/organizations/usage_report/messages` and `/v1/organizations/cost_report`.